To see the Academy enrollments that belong to an organization, a TypeScript program sends a GET request to /v1/organizations/academy/enrollments. Anthropic's TypeScript SDK wraps that endpoint in a method nested three levels below the client: `organization`, then `academy`, then `enrollments`. What comes back is typed `AcademyEnrollmentsPageCursor`, and the full method name is `client.organization.academy.enrollments.list`.

```ts
// Returns AcademyEnrollmentsPageCursor; params holds the request parameters
client.organization.academy.enrollments.list({ ...params })
```